**The route decides the element**

Whether the back end expects a form submission determines the markup of a Claude Platform OAuth (beta) button. With no such need, the default `<a class="claude-button">` link is enough. A route requiring a `POST` or another form submission is set as the action of a form that wraps this element:

```html
<button type="submit" class="claude-button">
  <!-- Claude logo <svg> -->
  Link your Claude organization
</button>
```

The existing CSS applies unchanged, and logo and label carry over. Since the route redirects to `https://auth.claude.com`, that host goes into any `form-action` directive of the Content Security Policy.